**What `tasks/get` returns under SEP-2663**

`tasks/get` is the method that MCP clients poll to retrieve an asynchronous task, and under SEP-2663 (the Tasks Extension proposal created 2026-04-27) it returns exactly what the underlying request would have returned. If that request ended in a JSON-RPC error, the status is `failed` and the `error` field MUST contain the error. If it produced a result, the status is `completed` and the `result` field MUST contain it, even for a tool result with `isError: true`. The SEP is a Final, historical record; authoritative requirements are in the current specification.